When the model calls the `type` member of the beta browser toolset (`browser_toolset_20260801`), the `tool_use` block's `name` is `type`, yet the driver method that handles it is spelled differently. Members like `navigate` and `left_click` share their names with their methods, while this one adds an underscore at the end. In an Anthropic TypeScript SDK driver, the method to override for it is `type_`.